**Service account credentials for user profile management**

A service account can create and manage user profiles on Claude Platform when it has the developer role or the admin role. Either role counts whether it's held in the organization or in the workspace. User profiles are the records, created with `POST /v1/user_profiles`, that let Anthropic distinguish one end customer's API traffic from another's. The rule differs for a credential that belongs to a person, who needs the developer, admin, owner or primary owner role in the organization.